**New to doing payroll here. One of my guys forgot to punch out last week. What does the payroll-prep skill in Anthropic's Small Business plugin put down for his hours that day?**

It puts down unknown. The payroll-prep skill tells Claude that a timesheet row with a clock-in time and no clock-out time gets its hours recorded as unknown, not estimated. In the skill's worked example, an employee named Marcus has a 6:40 AM clock-in and no clock-out on 3/12, and the intake report lists that shift as having no clock-out.

If your hours come from Gusto and you fill in the missing punch yourself, the skill has Claude write it with the `record_time` tool, using only times you stated and showing them to you first.